**Q: What did the International Rescue Committee's dashboard reveal about maternal care?**

The Claude-built dashboard surfaced a gap no one had seen across facilities before. From January through May 2026, more than 6,000 pregnant women attended prenatal checkups at facilities supported by the International Rescue Committee (IRC), while only 1,762 births in the same areas were attended by medical personnel. That prompted a field investigation into how women in conflict-affected areas navigate pregnancy and childbirth. It found patterns ranging from traveling to relatives in safer locations to relying on trained community midwives when health centers close. Those findings are now informing service access, planning, and outreach.